**Q: I assumed "command-line errors" in Claude Code only meant a typo in my flags when launching `claude`. Is that all the category covers?**

It covers more than launch flags. In Claude Code, command-line errors have four origins:

- the `claude` command line and its subcommands
- a command name that you submit at the prompt
- commands such as `/security-review`, which gather context by running shell commands before their prompt runs
- `/tui`, which relaunches the CLI

So an error that appears inside a running session can still be a command-line error, for example when you submit a command name at the prompt or run `/security-review` or `/tui`.